Anthropic's "Zero Trust for AI Agents" addresses regulated industries by naming five sets of rules: HIPAA, FINRA, GDPR, FedRAMP, and the EU AI Act. The guide states that these already impose requirements that align with Zero Trust, its framework for addressing threats to agents. It adds two pressures on timing: adoption deadlines are approaching, and competitive pressure means agent deployments aren't slowing down.